**Pull request: fix federated startup for the C# reporting service**

*Context.* The service calls the Claude API with the Anthropic C# SDK and Workload Identity Federation (WIF), which exchanges our identity provider's JWT for a short-lived Anthropic token.

*Change 1: token path.* The first request failed with a file-not-found error. `ANTHROPIC_IDENTITY_TOKEN_FILE` named a path that didn't exist, and the SDK opens that file only at exchange time. The projected-token volume is mounted, and the variable now matches it:

```bash
export ANTHROPIC_IDENTITY_TOKEN_FILE=/var/run/secrets/anthropic.com/token
```

*Change 2: workspace.* Our federation rule, which decides whether the JWT is accepted, covers two workspaces, so the exchange must name one. The deployment now sets `ANTHROPIC_WORKSPACE_ID` to the reporting workspace's `wrkspc_...` ID. Anyone reproducing this with a raw `POST /v1/oauth/token` should send the `workspace_id` body field. With the `ant` CLI, add `workspace_id` to a federation profile and set `ANTHROPIC_PROFILE` to its name.

*Change 3: error handling.* We now catch `WorkloadIdentityException` and log the HTTP status and the error details from the response body. The log's request ID column stays empty, because the C# SDK doesn't give a request ID for exchange failures.

*Note for teams copying this pattern.* The type name varies by language.

| SDK | Exchange failure type | Request ID |
| --- | --- | --- |
| Ruby | `Anthropic::Credentials::WorkloadIdentityError` | Yes |
| Go | `error` | Yes |
| Java | `UnexpectedStatusCodeException` | Yes |
| C# | `WorkloadIdentityException` | No |
| PHP | `OAuthException` | No |
| Others | `WorkloadIdentityError` | Yes |

Where the ID is available, it sits on the error, in the exception's response headers, or in the error's message.